Many fast-growing AI-native companies, by Anthropic's account, had already joined its founder program before October 6, 2026. Those early members had been given Claude credits and tools, had been connected with a community of builders, and had access to product features and ecosystem news. The program, which Anthropic started earlier in 2026 and then expanded on that October date, is Claude Startups.